**Getting summary or user analytics for an organization**

User analytics for an organization arrive as an `AnalyticsUserActivitiesPageCursor` from the /v1/organizations/analytics/users endpoint, and the Anthropic TypeScript SDK method that requests them is `client.organization.analytics.users.list`. Summary analytics arrive as an `AnalyticsSingleDayActivitySummariesPageCursor` from the /v1/organizations/analytics/summaries endpoint, requested through `client.organization.analytics.summaries.list`. GET is the HTTP verb in both cases.

```ts
// GET /v1/organizations/analytics/users
client.organization.analytics.users.list({ ...params })
// GET /v1/organizations/analytics/summaries
client.organization.analytics.summaries.list({ ...params })
```